"The type or namespace name `FileUploadParams` could not be found." A developer of a sheet-music catalog sees this compiler error after pasting an upload snippet into a C# project that imports only `Anthropic`. He wants to send scores to Claude as PDFs and can't tell where the missing types live.

The snippet uses the Claude Files API, which keeps an uploaded file under an ID. In the Anthropic C# SDK, its operations, such as `Upload` and `Download`, hang off `client.Files`. Its types, including `FileUploadParams` and `FileMetadata`, are in the namespace `Anthropic.Models.Files`. Importing that namespace brings them into scope. The API is out of beta and takes no beta header, provided the SDK is version 12.41.0 or later.

```csharp
using System.IO;
using Anthropic;
using Anthropic.Core;
using Anthropic.Models.Files;

AnthropicClient client = new();

FileMetadata meta = await client.Files.Upload(new FileUploadParams
{
    File = new BinaryContent
    {
        Stream = File.OpenRead("sonata.pdf"),
        FileName = "sonata.pdf",
        ContentType = new("application/pdf"),
    },
});
```